**Q: I assumed all the Zoom Probe SDK docs, API reference included, sit on developers.zoom.us. Correct?**

Not quite, because the API reference is on a different host. The Probe SDK reference map in the partner-built Zoom plugin for Claude (repository anthropics/knowledge-work-plugins) gives three canonical documentation links:

- Product docs: https://developers.zoom.us/docs/probe-sdk/
- Get-started guide: https://developers.zoom.us/docs/probe-sdk/get-started/
- API reference: https://marketplacefront.zoom.us/sdk/probe/index.html

The product docs and the get-started guide are on developers.zoom.us, as you expected, but the API reference is served from marketplacefront.zoom.us. The map lists the changelog separately from those three, and it is also on developers.zoom.us, at https://developers.zoom.us/changelog/probe-sdk/.